**Q: New to Managed Agents on Amazon Bedrock here. Which individual tools in the agent toolset can I configure separately with Terraform?**

There are eight. In the Anthropic Terraform provider (`anthropics/anthropic`, public beta), the `anthropic_beta_bedrock_agent` resource holds per-tool overrides in the list `tools.agent_toolset_20260401.configs`. An entry in that list configures a tool through an optional block named after it: `bash`, `edit`, `glob`, `grep`, `read`, `web_fetch`, `web_search` or `write`. This example adds overrides for two of the eight tools:

```terraform
tools = [{
  agent_toolset_20260401 = {
    configs = [
      { bash = { enabled = false } },
      { glob = { enabled = true } }
    ]
  }
}]
```

The `enabled` Boolean sets whether that tool is available to Claude.